Suppose a Claude configuration, meaning one combination of model, effort and thinking, costs slightly more per task than allowed, by an amount inside the measurement noise. A measured latency search treats that configuration as within the allowance. An equally small gap over the current cost still satisfies "no more than today's cost". The figure being judged is the cost of the configuration as a whole. All of this belongs to the rule called the cost limit per task, written down before the first comparison on the eval.